The reply `Reconnected "claude.ai Slack".` is what the Claude mobile app or claude.ai/code shows once the newly authorized Slack connector is reconnected in a Claude Code session you drive through Remote Control. To get there, send the slash command below, using the same name you gave `claude mcp login` but dropping the quotation marks. Sending it remotely requires that the session run in an interactive terminal, and typing it at the local Claude Code prompt also does the job.

```text
/mcp reconnect claude.ai Slack
```